GA, beta, not supported and unconfirmed are the four statuses that a Claude feature can have on a provider platform such as Amazon Bedrock, Google Cloud Vertex AI or Microsoft Foundry. PDF input is GA on all three, context editing is in beta on all three, and web fetch is not supported on Bedrock or Vertex AI. Unconfirmed is different from not supported: it says only that the feature had not been verified either way on that platform when the status was recorded.